Back-to-back turns in a Claude Managed Agents (beta) session can cost less per token, because a turn that comes soon after the previous one can read from the prompt cache. The window for this benefit is set by how long a cache entry lives. That lifetime is the entry's TTL, or time to live, and by default it is 5 minutes.